An invoice-processing service extracts line items as JSON across several turns. One reply fails to match the schema, so the developer rebuilds the conversation from the SDK thread helper's params. The faulty reply is still there as the final message.

That can happen with message threads, the beta Messages API feature (header `message-threads-2026-08-12`) that stores a conversation on the server. The helper can keep a response that didn't match, such as one that stopped with `schema_enforcement_failed` on a model later than Claude 5.5.

The new thread must exclude that response and finish on your own last message:

1. Check whether the helper's params end with that `assistant` message.
2. If they do, delete it from `messages`.
3. Send the remaining conversation, with `system` and `tools`, in a request carrying `"thread": {"type": "create"}`.

Do not run any tool calls from the bad response.